Granting someone administrator Console access is unnecessary when their only job is to compare an organization's live controls with a written baseline. Session duration, single sign-on enforcement, allowed IP ranges, content redaction, and retention windows can all be read over HTTP for any organization linked under the parent, one organization at a time. A Compliance Access Key with the `read:compliance_org_data` scope is the credential. The call that supplies these enforced values is Get effective organization settings in Anthropic's Compliance API.